Nadia's web app collects the one-time code Zoom sends back after a user signs in, puts it in a job queue, and trades it for access later. On busy days the queue backs up and the trade fails.

The delay is the likely cause. The zoom-oauth skill in the partner-built Zoom plugin (anthropics/knowledge-work-plugins) states that Zoom authorization codes expire in 5 minutes. An authorization code is what the app exchanges for a token, and the skill gives two instructions: exchange the code for a token immediately, and do not cache authorization codes.

Nadia should take the exchange out of the queue and perform it as soon as the code reaches her callback. The skill links to `concepts/token-lifecycle.md#authorization-code-expiration` for more on the expiry.